The Tella connector gives Claude a set of named tools for editing videos in Tella, a recording and sharing tool. Among them are `cut_clip`, `cut_clip_by_transcript`, `delete_clip`, `apply_video_edits` and `auto_crop`. Others have names beginning with "add": `add_zoom`, `add_layout`, `add_blur`, `add_highlight`, `add_overlay`, `add_text_overlay` and `add_sound_effect`. These tool names appear in the connector's listing in the Claude marketplace.